**Q: During a reconfigure in Claude for Manufacturing, do I get to see each edit before it lands in the plant profile?**

Yes. The onboarding skill's config profile contract in the Claude for Manufacturing plugin gives Claude three instructions for a reconfigure, which is an update to an existing plant profile. Claude is told to show the current value and the proposed value side by side, to change only what the user confirms, and to update `Configured`.

`Configured` is the date field near the top of the profile's `## Plant context` block:

```markdown
- **Profile version:** 2
- **Configured:** 2026-09-08
```

A proposed value that you do not confirm is left unchanged. `Profile version` follows a separate rule: it increments when the schema changes, not when a value changes.